On a knitting pattern marketplace, Claude tags each new upload with a difficulty level, using a request object built for single live calls. To tag the back catalog in bulk, the Java developer hopes to drop those same objects into one big submission.

The Message Batches API in the Java SDK uses a separate type for this. `.params(...)` on `BatchCreateParams.Request.Builder` takes only `BatchCreateParams.Request.Params`, and a `MessageCreateParams` won't fit there. The rewrite is small, because the batch builder has the same `.model()`, `.maxTokens()`, `.addUserMessage()` and `.addTool()` methods:

```java
BatchCreateParams.Request request = BatchCreateParams.Request.builder()
    .customId("pattern-4412")
    .params(BatchCreateParams.Request.Params.builder()
        .model("claude-opus-5-6")
        .maxTokens(16000L)
        .addUserMessage("Rate the difficulty of this cabled cardigan pattern")
        .build())
    .build();
```

For those methods, only the starting call changes: `BatchCreateParams.Request.Params.builder()`.